A headcount reconciliation comes back from Claude Cowork with its differences pre-tagged when the prompt says which categories to use. Business partners want four answers: who was hired outside the plan, which budgeted heads remain unfilled, who appears on the roster without payroll, and which contractors were coded as full-time equivalents. In shorthand, those are hired-not-planned, open reqs, ghost roster, and miscoded contractors.